**Q: What style, palette and figure size does the create-viz code template start from? I want my own plots to match.**

A: The template in the create-viz skill of Anthropic's Data Analyst plugin uses the `seaborn-v0_8-whitegrid` style, the `husl` palette and a figure with `figsize=(10, 6)`. It also marks a title and both axis labels as things to always include: the title is bold at font size 14, and the axis labels are at size 11. The relevant lines are these:

```python
plt.style.use('seaborn-v0_8-whitegrid')
sns.set_palette("husl")

fig, ax = plt.subplots(figsize=(10, 6))

ax.set_title('Clear, Descriptive Title', fontsize=14, fontweight='bold')
ax.set_xlabel('X-Axis Label', fontsize=11)
ax.set_ylabel('Y-Axis Label', fontsize=11)
```

Here `plt` is `matplotlib.pyplot` and `sns` is `seaborn`.